The agenda of every Model Context Protocol (MCP) working group or interest group meeting must be public and must link Project Policies. The agenda, or a link to it, should be posted before the meeting as a GitHub Discussion in the Meeting Notes category, and the notes must be published to the same discussion within 48 hours. Meetings run under the Code of Conduct and the Antitrust Policy, whose Conduct of Meetings section requires agendas and minutes.